**`tools.agent_toolset_20260401` in `anthropic_beta_bedrock_agent`**

`agent_toolset_20260401` is a block in the `tools` list of `anthropic_beta_bedrock_agent`, the resource that defines a Managed Agents agent on Amazon Bedrock in the Anthropic Terraform provider. It takes two attributes, both optional. `default_config` is the default configuration applied to all tools in the set. `configs` is a list of per-tool configuration overrides. Both can be left out, as the provider's example does:

```terraform
tools = [{ agent_toolset_20260401 = {} }]
```